**Q: A colleague told me plugin-dev is MIT-licensed and that I don't have to call its skills by hand. Is that true?**

Yes on both points. The plugin-dev plugin (Plugin Development Toolkit) for Claude Code is released under the MIT License, and its README refers readers to the repository, anthropics/claude-plugins-official, for details. The README also says that the skills load automatically when you ask relevant questions about building plugins. For example, its quick start pairs the question "How do I add an MCP server for database access?" with the mcp-integration skill, and pairs "Create a PreToolUse hook that validates file writes" with the hook-development skill.